The `fto-triage` skill in the ip-legal plugin of Anthropic's claude-for-legal repository includes a jurisdiction question in its intake for freedom-to-operate triage. It asks where the product will be made, used, sold, offered for sale and imported. The skill gives its reason in the question itself: each of those is a separate infringing act under 35 U.S.C. § 271. When the user specifies no jurisdiction, the triage defaults to the US.